Ingrid maintains build tooling and keeps a checklist for recreating her permission rules, hooks, and MCP servers in every place she codes with Claude. She expects to repeat it three times on her laptop.

Once is enough. `~/.claude/` and `~/.claude.json` hold Claude Code's setup, such as skills, plugins, hooks, permission rules, trusted folders, and MCP servers. Three places share that setup: **Code** in Claude Desktop on third-party (3P), the mode that uses an organization's inference provider; **Code** in standard Claude Desktop, where users sign in to claude.ai; and Claude Code in the terminal.

Sign-ins to MCP servers made in **Code** are kept in Claude Code's own credential store, which the same three share. For Ingrid, a folder she trusts or a permission rule she edits in one of them is part of the setup that the other two use.